`ANTHROPIC_API_KEY` and `ANTHROPIC_AUTH_TOKEN`, when either is set in the environment, outrank two ways of choosing a profile (a stored sign-in) in the Claude Platform `ant` CLI: the active profile and a profile named by `ANTHROPIC_PROFILE`. API requests are then made with the key or token from the variable. The CLI makes this visible by printing a note on stderr.